**Zoom RTMS webinar scopes**

The `webinar:read:*` scopes for Zoom RTMS give an app access to webinar stream data, and they are added on top of the meeting scopes rather than in place of them. The RTMS webhooks reference in the partner-built Zoom plugin (anthropics/knowledge-work-plugins) lists four:

| Scope | Purpose |
|---|---|
| `webinar:read:webinar_audio` | Access webinar audio |
| `webinar:read:webinar_video` | Access webinar video |
| `webinar:read:webinar_transcript` | Access webinar transcripts |
| `webinar:read:webinar_chat` | Access webinar chat messages |